**How does Claude know my base64 string is a PNG?**

*New to the C# SDK. I've encoded a diagram, but a base64 string has no file extension. Where do I state the format?*

Use the `MediaType` property. `Base64ImageSource` in the Claude API C# SDK has two properties to set: `Data`, which takes the base64 string, and `MediaType`, which names the format. For a PNG the value is `MediaType.ImagePng`.

```csharp
string imageData = Convert.ToBase64String(File.ReadAllBytes("diagram.png"));

var image = new ImageBlockParam
{
    Source = new Base64ImageSource { Data = imageData, MediaType = MediaType.ImagePng },
};
```

`File.ReadAllBytes` comes from `System.IO` and `Convert` from `System`, and you also import `Anthropic.Models.Messages`. Add `image` to the `List<ContentBlockParam>` that forms the user message's `Content`.